**Q: I figured the only way to get region-relevant search results from a Claude Managed Agents agent was to write "assume the user is in Lisbon" in the prompt. Is there a real setting?**

There is: `user_location`. It localizes search, and it belongs on the toolset `configs` entry for the web tools (`web_search` and `web_fetch`) in Claude Managed Agents, which is in beta.

Two neighboring fields on that entry are worth knowing:

- `enabled` switches a web tool on or off, so an agent with no need for `web_fetch` can have it turned off.
- `max_content_tokens` caps how much fetched content comes back.

Site restrictions live there too, as `allowed_domains` and `blocked_domains`.